**The `pipeline_tokens` dictionary in the financial Skills notebook**

`pipeline_tokens` is the running token counter in the automated reporting pipeline of the Claude Cookbook notebook "Claude Skills for financial applications" (published October 15, 2025). The Python code, which uses the Anthropic SDK with `claude-sonnet-5-5`, starts both keys at zero. After each step (Excel, PowerPoint, PDF) it adds that response's `usage.input_tokens` and `usage.output_tokens`. At the end it prints total input, total output and the combined figure. Below, `excel_response` is the API response from the Excel step.

```python
pipeline_tokens = {"input": 0, "output": 0}

pipeline_tokens["input"] += excel_response.usage.input_tokens
pipeline_tokens["output"] += excel_response.usage.output_tokens

print(f" Total Input Tokens: {pipeline_tokens['input']:,}")
print(f" Total Output Tokens: {pipeline_tokens['output']:,}")
print(f" Total Tokens: {pipeline_tokens['input'] + pipeline_tokens['output']:,}")
```